**Briefing for an incoming on-call: reading your On-Call Kit handoff**

If your team uses Anthropic's On-Call Kit, the `handoff` skill has Claude post a message to the channel for your shift, with a full doc attached or linked. This is what to expect in each.

**The message.** It opens with an Exec summary: how many incidents (resolved and monitoring), how many pages, and anything systemic in a single clause. On-call health, Intake health, Watch this week and Start here follow, and then the Full doc link. Anyone new to the channel is pointed to `ONBOARD.md` for how to read a diagnosis, challenge one, or silence a routine.

**On-call health.** You should see this every week, since it is the required weekly metric. It sets incidents and pages against last week's, split between business-hours and off-hours, and adds false pages, the rubber-stamp fraction (diagnoses acted on with no recorded verification step) and the direction of the trend. The whole setup is measured over time through this section, as `eval/replay.md` describes, so Claude is told never to leave it out or soften it.

**The full doc.** For every incident you get what happened, in one linked sentence written for a fresh reader; what it means, that is, pattern or one-off and whether there is systemic risk; and what you should do, which is nothing, monitor, or a named action. Open items are ordered by "will this page you?", so the oldest is not necessarily first. Preventable repeats appear as playbook gaps with proposed reference-file amendments, following rule 9: fix the playbook, not just the incident.

**Drift flags.** Rule 9 also means that flags about changes between incidents reach you as proposals and never as edits: "re-run Discover for this binding," a reference-file amendment PR, or "re-run the replay against post-change incidents". A quiet week without drift reads "no drift detected."